Every turn, including the first, should carry the `diagnostics` object if you use cache diagnostics on the Claude API. The opening turn sets `"previous_message_id": null`. The reason dates to September 9, 2026, when the API stopped storing fingerprints for requests that lack the object. Sending only the `cache-diagnosis-2026-04-07` beta header did not make a request fail, but it left no fingerprint behind. A later turn whose `previous_message_id` refers to such a request reports `previous_message_not_found`.